A debate practice bot marks only "sensitive" topics for a backup model. Its developer attaches the beta header to those turns and leaves it off when the student asks something mild, such as how long a rebuttal should be.

That per-turn switch breaks conversations. With server-side fallback, the beta Claude API feature that retries a refused request on another model, a response can include a `fallback` block. Once that block is part of the message history, the API accepts the history only when the request has a `server-side-fallback` beta. A mild follow-up sent without it fails with a 400 `invalid_request_error` about the input tag `'fallback'`.

The decision belongs at the conversation level: send the beta, such as `server-side-fallback-2026-07-01`, on the first request and on every request after it.